**Follow-up request rejected after a programmatic tool call**

First request works: my Go tool has `AllowedCallers` set, and I get a pending `ToolUseBlock` back. I run the tool, send the result with the same model and tools, and the Claude API refuses the second request. My manual loop never had to carry extra state. Ideas?

**Answer:** Check whether you sent the container id. In programmatic tool calling, the request after a pending call has to include it, and the API rejects the request when it's absent. The id is at `response.Container.ID`. In the Anthropic Go SDK, `Container` is a union, and `OfString` takes the id:

```go
id := response.Container.ID
next.Container = anthropic.MessageCreateParamsContainerUnion{OfString: anthropic.String(id)}
```

Here `next` is your follow-up `anthropic.MessageNewParams`. Its user message must also contain nothing except `tool_result` blocks.